**Prompt caching rates for Claude Opus 4.5?**

Three prices apply, each per million tokens (MTok):

| Operation on Claude Opus 4.5 | Price |
| :-- | :-- |
| 5-minute cache write | $6.25 / MTok |
| 1-hour cache write | $10 / MTok |
| Cache read | $0.50 / MTok |

Both kinds of write cost more than the model's $5 / MTok base input price, and the 1-hour write is double it. A read costs 10% of base input. As an example, writing 100,000 tokens to the 1-hour cache costs $1.00, and each read of those tokens costs $0.05. The 10% ratio isn't universal: the price of a cache read differs by model, and on Claude Opus 5.6 it is 5% of base input.